Java users of the Anthropic SDK have one approach for long GitHub Actions jobs under Workload Identity Federation (WIF): refresh the JWT file by rerunning the fetch step or looping it in the background. Outside Java, a second approach skips the file path. Instead of reading GitHub's token from disk, the SDK is handed code that requests it straight from `ACTIONS_ID_TOKEN_REQUEST_URL`. That code is called a token provider, and it takes the place of `ANTHROPIC_IDENTITY_TOKEN_FILE` for authenticating to the Claude API.